A controller wants all her accountants to reconcile cash accounts with Claude the same way, without emailing each of them a set of instructions and a note about which data source to use.

A Claude plugin fits. It is an installable bundle of skills (instructions for a task) and connectors (access to a team's tools and data), and it can be distributed to particular teams or to the entire organization.

Suppose an accountant with the Finance plugin installed asks Claude to reconcile the December cash account. Claude loads the reconciliation skill, which gives steps for matching the general ledger to the bank. The data-warehouse connector retrieves the trial balance and transactions. Claude compares them, flags discrepancies, and writes the workpaper back. The connector fed the data, the skill directed the work, and the plugin delivered both pieces.